**Q: Does the S&P Global earnings preview skill consider the wider industry, or only the company?**

Sector context gets its own search. The fifth Phase 4 query in the `earnings-preview-single` skill, part of the partner-built S&P Global plugin in Anthropic's `anthropics/financial-services` repository, is built from the company's industry or sector rather than its ticker:

```
[company industry/sector] sector outlook trends
```

Claude runs it through the Kensho Grounding `search` tool and records sector-level tailwinds and headwinds, macro data and competitive dynamics. As with the other four searches in that phase, Claude must not skip it, and it appends the results to `/tmp/earnings-preview/kensho-findings.txt` immediately.